Tomás lets a Claude Code background session work on his game's level editor, and it starts a file watcher as a background shell command. When the session's process gets restarted, the watcher survives. He would like such commands to end together with the process that launched them.

Survival is the default: when the supervisor stops, restarts or updates a background session's process, that process's background shell commands carry over to the session's next process. Setting `CLAUDE_CODE_DISABLE_BG_EXIT_HANDOFF` to `1` stops them instead. It needs Claude Code v2.1.196 or later.

```json
{
  "env": {
    "CLAUDE_CODE_DISABLE_BG_EXIT_HANDOFF": "1"
  }
}
```

That block goes in `~/.claude/settings.json`. One case is unchanged: when Tomás backgrounds a session himself with `←` or `/background`, in-flight background work still carries over.